Ravi's inventory agent adds a short reminder to the history on every pass through its loop. It worked until he began condensing long conversations, and now the loop sometimes throws right when the summary arrives.

He uses the Anthropic TypeScript SDK's tool runner with the `compact-2026-09-04` beta. While his loop body is handling the compaction response (`stop_reason: 'compaction'`), the history is locked, because that response is about to replace the messages. Both `pushMessages()` and replacing `messages` through `setMessagesParams()` throw at that point. Other params remain changeable. Ravi skips his history edits for that message:

```ts
for await (const message of runner) {
  if (message.stop_reason === 'compaction') continue;
  // edit the history here
}
```

His size check needs no such guard. Calling `compactBeforeNextTurn()` while handling the compaction response does nothing, so a token threshold won't compact twice.